**`No available IDEs detected` in the Claude Code CLI**

`No available IDEs detected` is a message you may see after typing `/ide`, the Claude Code CLI command used to connect an external terminal session to VS Code. When it appears, check two things: that the Claude Code VS Code extension is installed, and that the folder where you ran `claude` is open in VS Code.